A warm introduction to the people behind a business depends on knowing who on a team is already connected to them. One Claude plugin addresses this, telling users they can "See your team's connections to the people behind a business and find warm introduction paths through network tracking." That description comes from the marketplace listing for Specter, a company discovery and research plugin.